**How can my app authenticate at the token endpoint for signing in with Claude, and what algorithms are accepted if I sign a JWT?**

For signing in with Claude, which is in beta, the discovery document answers both parts. The field `token_endpoint_auth_methods_supported` names three methods: `private_key_jwt`, `client_secret_post` and `none`.

The signing algorithms for token endpoint authentication are in `token_endpoint_auth_signing_alg_values_supported`, which has twelve entries: `ES256`, `ES384`, `ES512`, `ML-DSA-44`, `ML-DSA-65`, `ML-DSA-87`, `PS256`, `PS384`, `PS512`, `RS256`, `RS384` and `RS512`.

Don't confuse that list with the one for ID tokens. The separate field `id_token_signing_alg_values_supported` covers the ID tokens your app receives, and it holds only `ES256` and `RS256`.